If a code cell shows no output after Claude has replaced it, running the cell again brings the output back. And if you want Claude to base its edit on your newest cells, save the file before making the request. Both habits apply when you have Claude edit a Jupyter notebook through the Claude Code extension for VS Code.